# Four wrong assumptions about Managed Agents webhook deliveries

Experience with other webhook systems can mislead a developer who receives Claude Managed Agents notifications, the signed HTTPS POST requests that Anthropic sends when a resource such as a session changes state. A *delivery* below means one attempt to send an *event*; an event may be delivered more than once through retries.

**"The `webhook-id` header is a fresh number for each attempt."** It is not. The header repeats the top-level `id` from the JSON body, and all retries of one event show the same value in both places.

**"`id` and `data.id` are two copies of one identifier."** They refer to different things. A top-level value such as `whe_9d5c1f7e...` stands for the event and serves as the deduplication key. The nested `data.id` is deprecated and contains the ID of a resource, for instance `session_01XYZ...`.

**"`created_at` tells me when this request was sent."** That body field marks when the event took place. To know when a given attempt was made, read the `webhook-timestamp` header. An activity timeline for a session would be ordered by `created_at`, whereas a question about when Anthropic tried your endpoint is answered by the header.

**"The endpoint has to return exactly 200."** Every 2xx status counts as an acknowledgement. A route that returns an empty 204 has confirmed receipt, and so has one that returns 200 or 202.

Taken together, a retry keeps the event's identity in `id` and `webhook-id`, still reports the event's time in `created_at`, and carries the time of its own attempt in `webhook-timestamp`. A receiver that recognizes the `id` can skip the work and answer with any 2xx code.